**Q: What files do I end up with after Step 3 of prospect intake?**

Step 3 (The Three Outputs) of the prospect-intake skill in Anthropic's Claude for Financial Advisors plugin has Claude write three separate markdown files in the working folder:

```
prospect-summary.md
analyst-handoff.md
what-to-expect.md
```

The skill labels them with letters. Output A, the prospect summary, is `prospect-summary.md`, a plain-English document for the prospect. Output B, the analyst handoff, is `analyst-handoff.md`, an internal document for the firm's analyst team. Output C, the what-to-expect memo, is `what-to-expect.md`, a brief and friendly note for the prospect.